# How the Compliance API reports credential failures: 404 or 401

Anthropic's Compliance API separates two kinds of credential failure and, on most endpoints, gives them different status codes.

In the first kind, the request presents nothing the API accepts as a credential. The key is absent, or it belongs to a type other than the Compliance Access Key (prefix `sk-ant-api01-`) and the Console Admin API key (prefix `sk-ant-admin01-`). Sending a Developer API key, which begins `sk-ant-api03-`, is an example. The usual response is a 404 of type `not_found_error` whose entire message is `Not found`.

In the second kind, the key is one of the two accepted types but does not authenticate. Every endpoint reports this as 401 Unauthorized.

Two endpoints depart from the pattern for the first kind. The organization settings endpoint and the Security posture endpoint reply to a missing or wrong-type key with 401 `authentication_error`:

```text
GET /v1/compliance/organizations/{organization_id}/settings
GET /v1/compliance/organizations/{organization_id}/security_posture
```

| Request carries | These two endpoints | Other endpoints |
| --- | --- | --- |
| No key | 401 `authentication_error` | 404 `Not found` |
| A key of the wrong type | 401 `authentication_error` | 404 `Not found` |
| An accepted key type that fails to authenticate | 401 | 401 |

A 401 from the settings endpoint therefore leaves all three causes open.

An API key is also not the right credential for every request. A flagged message read uses an access token for flagged messages in place of a key. On Claude Models on Google Cloud (Anthropic managed) and on Claude Platform on AWS, requests use that platform's credentials.